Keeping the API key and model choice in environment variables lets them change without edits to Python code. After `load_dotenv` loads a `.env` file, `ANTHROPIC_API_KEY` supplies the key and `ANTHROPIC_MODEL` supplies the model, falling back to `claude-sonnet-4-6` when unset:

```python
API_KEY = os.getenv("ANTHROPIC_API_KEY")
MODEL = os.getenv("ANTHROPIC_MODEL", "claude-sonnet-4-6")
client = Anthropic(api_key=API_KEY)
```

Beta headers for Claude Skills go on each request that uses Skills rather than on the client object. This is how the Claude Cookbook notebook "Introduction to Claude Skills," dated October 14, 2025, configures its `Anthropic` client from the Python SDK.